A question gets one live answer, a topic gets the whole picture, and a name gets its record. This is how Dazzer, a memory shared by a user and their team's AI tools, answers from what has been recorded. Each claim is to be anchored in a record that was returned. The Dazzer plugin in the Claude plugin marketplace sets out these rules in its checking-before-answering skill.